`access_mode` is a string in each `github_access` entry of the Compliance API activity `ccr_agent_proxy_profile_created`, and it states how a Claude Code agent proxy profile (a reusable bundle of access policy) grants GitHub repository access. The value "none" means no access. The value "list" means exactly the repositories in `repos`, plus those in `read_only_repo_ids` for reading only. The value "all" is a legacy one, from policies created before per-repository grants were required, and it can no longer be assigned.